**Upgraded to the latest Claude SDK, and the session tool runner now sits on one of my Managed Agents custom tool calls without running it. I thought the runner handled approvals too?**

It doesn't approve calls for you. In the latest SDK release, the session tool runner and the environment worker hold any call whose `evaluated_permission` is `ask` until your own code sends the `user.tool_confirmation` for it. Your event loop has to allow or deny each such call, and a tool whose `permission_policy` is `auto` can produce `ask` as well as one set to `always_ask`.

Stay on that release: an older SDK can run every call, including denied ones, and the types for the new custom tool permission fields also need the latest version.